Keeping a group trip's flights, stays, transport, activities, tickets and travel documents together is the job of a shared itinerary, meaning one plan that several people can work on. Friends and an AI assistant can help assemble and revise it as arrangements develop. This is how Tineo, which can be connected to Claude through a marketplace plugin, describes what its service does.